What was examined, what was left out, and what to do next are the three things a reader should take away from a triage of potentially blocking patents. To get there, Claude writes with technical precision, works through claims one element at a time, and ties each flag to a particular claim element or known patent. Hedging stays out of the body, since "the guardrails at the top and bottom do the scope work, and the analysis does the analysis." These are the tone rules of `/ip-legal:fto-triage` in Anthropic's claude-for-legal ip-legal plugin.